Typing "Make me a water tracker widget" into a Claude chat produces a custom Home Screen widget for iPhone or iPad, provided the chat isn't incognito. Anyone who prefers a ready starting point can pick a template under Settings > Widgets in the Claude app. Choosing the newest Opus or Sonnet model gives the best widgets. This Claude for iOS feature is in beta for the Pro, Max, and Ultra plans.